**Timeline: how Kepler arrived at its verification layer**

**The Palantir years.** Vinoo Ganesh and John McRaven spent years at Palantir building data systems for defense, energy and financial firms. The work shaped how they think about trust where answers must be verifiable.

**Before the founding.** The two spoke with 147 financial firms, including private equity, hedge funds and investment banks. At almost every one they heard that people wanted AI for research and that no one trusted what it produced. "How am I supposed to trust something I can't audit?" a managing director asked them. Anthropic's account explains the gap: every figure in a filing, deal pitch or research report must be verifiable against source documents, yet traditional analytics tools pull data without being able to interpret or decompose a freeform question. AI systems can interpret, but they compute in the same step, so the numbers come from a model that can err.

**2025.** Kepler was founded, with Ganesh as CEO and McRaven as CTO. Its answer to the trust problem was deterministic infrastructure acting as a trust and verification layer for AI in financial services, on a stack of AWS, Rust, Python and containers for orchestration.

**Choosing a model (undated).** The team benchmarked all frontier models. Performance was comparable on straightforward queries. On long plans with interdependent steps, every model except Claude began taking shortcuts or losing constraints by step four or five. Ganesh said that on Kepler's workloads Claude "consistently held the plan together," whereas others would "quietly drop a constraint by step five." The Claude version tested was not named.

**April 30, 2026.** Anthropic published its profile of Kepler in the series "How startups build with Claude."